Two teams at a software company report to the same operations manager. One runs a single AI helper that answers customers, and the other coordinates several AI programs that do research together. The manager wants one set of principles for reviewing both projects.

Anthropic's guide "Building effective AI agents" supplies one. Whether an organization deploys a single customer service agent or orchestrates multi-agent research systems, the guide says its "North Star", or guiding aim, must be three things: modular designs, comprehensive observability, and clear success metrics that connect directly to business outcomes. Because the guide applies these at both ends of the range, the manager can put the same questions to each team. Is the design modular? Is the system's behavior fully observable? Does each success metric link directly to a business result? The size of the system does not change the list.